The "Export data" button starts a Claude data export, which gives a user a copy of their user information and chat history. It sits under Settings > Privacy in the Claude web app and in Claude Desktop. The procedure has two steps: open Settings > Privacy, then click "Export data". Claude for iOS and Claude for Android cannot run an export.